Before approving a new vendor, the accounting department of a Tokyo design agency checks one thing: whether the tax that the vendor charges can be credited back. The creative team wants Claude, so the accountant, Ms. Sato, needs an answer about Anthropic.

Anthropic has completed registration in Japan as a qualified invoice issuing business. That status matters because Anthropic charges Japanese customers a 10% consumption tax (JCT) from April 1, 2026, and the registration allows corporate customers to claim input tax credits for it. Ms. Sato can record Anthropic as a registered issuer of qualified invoices under the number T7700150134388. The credit is for corporations that are subject to consumption tax; individual customers cannot receive it. How the agency claims the credit is a question for its tax representative.